Nadia's platform team at an engineering consultancy sends its Claude Code cloud sessions to machines that the company operates. She builds the image for those machines and asks whether a model restriction baked into it will ever be read, since she has heard that files don't reach cloud sessions.

That limit describes Anthropic-hosted environments, where managed settings files are not delivered. Sessions that an organization routes to a self-hosted environment run on the organization's own compute, and they also read the managed settings file in the runner image. Nadia can therefore place the `availableModels` allowlist, which restricts the models users can select, in that file:

```json
{
  "availableModels": ["sonnet", "haiku"]
}
```

Being read doesn't guarantee that the file takes effect. Whether it applies follows Claude Code's rules for combining managed sources, so she should check it against any other managed settings her organization delivers.